Thinking blocks, the content blocks that carry a model's reasoning in the Messages API, come with two handling rules on Claude Haiku 5.5. First, a stored conversation is replayed through the account that produced it, not through a different one. Second, code that sends thinking blocks back keeps the conversation append-only: `system`, `tools`, and earlier `messages` stay unchanged from one request to the next, and new turns go at the end.